**Q: Any prompt text that trims Claude Fable 5.1's thinking at `xhigh` or `max` effort without lowering the effort?**

Yes. Append this note to the end of the user message, replacing `[max_tokens]` with the request's real `max_tokens` value, for example 64,000. It makes thinking much shorter on prose and code requests.

```text
Everything produced in one reply, including any reasoning or drafting done before the reply, counts toward a single limit of about [max_tokens] tokens. If that limit is reached before the reply is finished, the person receives a cut-off response and has to start over. Composing an entire output or deliverable in full as reasoning and then again as a reply would double the length of the turn without improving the result, so don't do that.

Instead, when the person has asked for a long or effort-intensive deliverable such as a multi-section document, a large table or dataset, or a complete code file, spend extra effort on understanding the request, checking the inputs the answer depends on, settling the structure and other difficult decisions, and otherwise using the reasoning space to reason and the output space to write an output. Usually it is not needed to draft an output multiple times.
```

Also size `max_tokens` for thinking plus reply.